Devon writes the style guidance for a small newsroom and keeps it as a skill on claude.ai that syncs to Claude Code. He edits the skill in the browser while no Claude Code session is in use, waits the ten minutes he is used to, and suspects that syncing is broken because the check seems not to have run.

The interval changed. Claude Code 2.1.293 (October 7, 2026) changed claude.ai skill syncing to check for changes about every 40 minutes, instead of every 10, while no session is in use. The longer interval was stated only for that idle condition, and the 40 minutes is approximate. A wait of more than ten minutes on an idle install is therefore expected on 2.1.293 and is no sign of a fault. `claude --version` shows which version Devon has.